Halfway through a category-by-category review, an in-house counsel at an education company hits one finding that is far too tangled for a few lines in a memo: the feature is a product aimed at children. He wants that single issue examined at length without bloating the rest of the review.

Anthropic's claude-for-legal repository covers this in the launch-review skill of its product-legal plugin. If a finding is complex enough to need its own document, the skill tells Claude to spawn a deeper assessment through a second skill, feature-risk-assessment. A children's product is one of the two examples given; a novel AI feature is the other. The launch review still walks every category in the team's framework, while the hard finding gets separate treatment. The plugin lists feature risk assessments among the workflows for product counsel, and for general counsel or legal leadership on escalated items.